**`span.outcome_evaluation_ongoing` heartbeat**

`span.outcome_evaluation_ongoing` is a periodic heartbeat in the event list of a Managed Agents session (beta, Claude API). It is emitted while an outcome evaluation cycle, the grading of the agent's work against a defined outcome, is in progress. Each heartbeat carries `iteration` and `outcome_id`, along with `id` and a `processed_at` timestamp for when it was emitted. The heartbeats fall between the matching `span.outcome_evaluation_start` and `span.outcome_evaluation_end` events, and their job is to separate an evaluation that is actively running from one that is stuck.

```
GET /v1/sessions/{session_id}/events?types[]=span.outcome_evaluation_ongoing
```